A machine shop has one shared Windows workstation where several people sign in to Claude Desktop with different accounts. The administrator wants Claude never to operate that computer, whoever is signed in.

The policy key `computerUseEnabled` fits because it acts on the computer. Set to false, it turns off computer use on that machine for every account. The key is a Boolean, not set by default, and works in one direction only: true doesn't turn computer use on. It's available to administrators on Team or Enterprise plans and requires Claude Desktop version 5.1231.0 or later.

On Windows it is a DWORD value of 0 under `HKEY_LOCAL_MACHINE\SOFTWARE\Policies\Claude`:

```powershell
Set-ItemProperty -Path "HKLM:\SOFTWARE\Policies\Claude" -Name "computerUseEnabled" -Value 0 -Type DWord
```

While that machine-level key holds any value, Claude Desktop doesn't read `HKEY_CURRENT_USER\SOFTWARE\Policies\Claude`, so per-user policies on the workstation stop being read.